`Hub.post(sender, recipients, content)` delivers messages in the Claude Cookbook's async multi-agent orchestration recipe, where `Hub` is the Python class holding each agent's inbox, event and status. For every registered recipient it appends `{"from": sender, "content": content}` to the inbox, sets that recipient's event, and adds the ID to the list it returns. Unregistered recipients are skipped, and the `send_message` tool result later lists them for the sender as unknown.

```python
def post(self, sender: str, recipients: list[str], content: str) -> list[str]:
    delivered = []
    for rid in recipients:
        if rid in self.status:
            self.inbox[rid].append({"from": sender, "content": content})
            self.event[rid].set()
            delivered.append(rid)
    return delivered
```